**Logging in to Claude Code, with or without the browser prompts**

Once Claude Code is installed, you log in by running `claude` and following the prompts in the browser. The login prompt is bypassed when two conditions both hold. First, an API key has been set in your environment. Second, you approve that key when Claude Code asks whether it should use it. The environment variable that holds the key is `ANTHROPIC_API_KEY`.